**Someone told me the self-hosting exception for Claude Managed Agents extends to HIPAA as well as data retention. True?**

That mixes up two separate statuses. Claude Managed Agents is not eligible for HIPAA, and this applies to all Managed Agents sub-features. Session threads, where each agent of a multiagent session does its work, are one of those sub-features, so they aren't HIPAA eligible either. The self-hosting exception that you heard about belongs to zero data retention (ZDR): Managed Agents is not eligible for ZDR, except for self-hosted Managed Agents under Legacy ZDR. The applicable endpoints are `/v1/agents`, `/v1/sessions` and `/v1/environments`. Managed Agents is in beta, with the header `managed-agents-2026-04-01`.